`constructor`, `hasOwnProperty`, `isPrototypeOf`, `propertyIsEnumerable`, `toLocaleString`, `toString`, and `valueOf` are member names that every JavaScript object has, and Claude Code reserves them as plugin marketplace names. `claude plugin marketplace add` refuses a marketplace that uses one, reporting `Claude Code reserves this name and cannot register a marketplace under it`. The check requires Claude Code v2.1.296 or later.